Whenever its bin-collection agent is denied entry to the routing MCP server, a waste hauler's wrapper script abandons the session and opens a fresh one, hoping for a clean slate.

A fresh session doesn't provide one. The agent uses a workload authorization grant, part of Claude Managed Agents (beta, by request): Anthropic signs a short-lived grant identifying the agent and exchanges it for an access token. After the authorization server refuses a grant, Anthropic backs off before it sends another, even for new sessions.

There are two ways forward. Sending the existing session another message tries again. Replacing the `wag` credential requests a new token immediately: record its current values, archive or delete it, and create a new one. Record first, because an archived `wag` credential has no value for `scope`, `aud_tenant` or `issuer`.